**So if I run the On-Call Kit's setup and don't override anything, we just get the CI incident categories by default, yes?**

No, the CI names in the templates of Anthropic's On-Call Kit (anthropics/oncall-kit) are "placeholders, not defaults," in the README's words. The setup skill, a markdown instruction file for Claude called oncall-setup, has a mining phase that discovers your team's own failure classes, the categories of incident, from your team's own incident history. Setup reads past incidents such as alert threads, pager history and postmortems, and drafts playbooks from what the team actually did, which you then review and correct. In the incident channel, setup is started with this message:

```
@Claude run the oncall-setup skill
```